**Q: Shouldn't new Claude Code users just hand it a big project on day one and let it run? I thought that was the whole point.**

Guided usage is the recommended start for new Claude Code users, and more autonomous work comes later. Encourage newcomers to:

1. Try Claude Code for codebase Q&A, or on smaller bug fixes or feature requests.
2. Ask Claude Code to make a plan.
3. Check its suggestions.
4. Give feedback if it's off-track.

Working with Claude Code is a new paradigm for these users. As they come to understand it better over time, they become more effective at letting Claude Code run more agentically, so the larger hands-off tasks that you have in mind suit people who have had this practice.